**Q: What model does Firecrawl run Claude Tag on, and did it change?**

It changed. Firecrawl had Claude Tag, Anthropic's agent for team channels, running on Claude Opus 5 and moved it to Claude Opus 5.5. The switch came within two days of the September release of Claude Opus 5.5, a model with a 1M-token context window.

Anthropic's Firecrawl case study lists three reasons for the move: Claude Opus 5.5 is faster, it does better work, and it costs less to run. Firecrawl had begun shifting its workflows to Claude Tag in late June 2026.